Anthropic runs the Verification Portal as its site for program applications. A company that uses Claude inside a software vendor's product, such as a coding assistant, gets there by opening a link that the vendor provides, typically to apply for zero data retention or Enterprise Frontier Safeguards (EFS, in beta) at the vendor's request. The portal has its own vocabulary for the vendor and refers to it as a platform or a partner.